**Q: Okay, I like the idea of the morning summary in the email-agent demo from claude-agent-sdk-demos, but is it going to send me a pile of loud alerts every day?**

You get one message per run, and it is high priority only when there is urgent mail. The TypeScript `daily_summary` listener starts a `parts` array with the unread total, then adds a line for each category that isn't empty: urgent, regular, with attachments and newsletters. A shortened version of its code:

```typescript
const parts = [`☀️ Good morning! You have ${unread.length} unread emails`];

if (urgent.length > 0) parts.push(`\n• ${urgent.length} urgent 🚨`);
// similar lines for regular, attachments and newsletters

await context.notify(parts.join(""), {
  priority: urgent.length > 0 ? "high" : "normal"
});
```

Here `unread` and `urgent` are arrays of emails, and `context` is the `ListenerContext` given to the handler. On mornings with nothing urgent, the notification goes out as `"normal"`.